**`GET /healthz` on a Claude Code self-hosted runner**

`GET /healthz` is the health endpoint of a Claude Code self-hosted runner, the process that executes cloud sessions inside your network. It is served on port 8080 by default, and `--health-port` changes the port. After startup, it returns `200` whenever the process is alive, so a probe on it detects a dead process but not a stuck one. To catch a runner that stopped polling for work, alert on the `last_poll_age_seconds` series from `/metrics`. Self-hosted environments are in public beta on Team and Enterprise plans.